**"no tools" or an endless "looking for existing agent" in Agent Battle**

A participant in Agent Battle, the Claude Managed Agents workshop built around a Minecraft bot, may find that `my_agent.py` reports "no tools" or never gets past "looking for existing agent". Both symptoms have the same cause according to the `cwc-fix` command in anthropics/cwc-workshops: a stale cache entry refers to an agent that is dead. Another attempt should be made after running `rm -f .agent_cache.json`, which removes the file holding that reference, `.agent_cache.json`.